A brewery's inventory tool lives on GitHub, and its maintainer wants an agent to read the project's files and track down a rounding error. His first idea is a script that zips the project and feeds it to the agent piece by piece.

Claude Managed Agents handles this by mounting the GitHub repository as a session resource. In the Anthropic Java SDK (beta namespace), he calls `.addResource(...)` on `SessionCreateParams.builder()` and passes a `BetaManagedAgentsGitHubRepositoryResourceParams`:

```java
import com.anthropic.models.beta.sessions.BetaManagedAgentsGitHubRepositoryResourceParams;

var session = client.beta().sessions().create(SessionCreateParams.builder()
    .agent(agent.id())
    .environmentId(environment.id())
    .asyncTools(BetaManagedAgentsSessionAsyncToolsEnabledParams.builder().build())
    .addVaultId(vault.id())
    .addResource(BetaManagedAgentsGitHubRepositoryResourceParams.builder()
        .url("https://github.com/org/repo")
        .mountPath("/workspace/repo")
        .authorizationToken("ghp_your_github_token")
        .build())
    .build());
```

The repository is mounted at `/workspace/repo`. The agent has to exist before the session does: it is created once during setup and referenced by its stored ID. The vault supplies the GitHub MCP credential.